**Calling a Claude API beta without an SDK**

Suppose an application builds its own HTTP requests to the Claude API and needs an experimental feature on `POST /v1/messages`. Such a request carries four headers. The API key goes in as a bearer token, the API version is `2026-10-21`, and the body is declared as JSON. The remaining line names the feature, and that header is `anthropic-beta`.

```http
POST /v1/messages
content-type: application/json
Authorization: Bearer YOUR_API_KEY
anthropic-version: 2026-10-21
anthropic-beta: BETA_FEATURE_NAME
```